A pixel budget of up to 3.75 MP (megapixels) means less downscaling of screenshots before a computer use model sees them. In its May 13, 2026 computer and browser use guide, Anthropic pairs that point with a test finding: the model with this budget clicked about as precisely as Claude Sonnet 4.6. For developers who want Opus-level reasoning together with strong click accuracy, Anthropic calls that model, Claude Opus 4.7, a strong choice.